The `card-declines.md` reference in the On-Call Kit's fictional web-shop example, from Anthropic's oncall-kit repository, gained this instruction during validation: "check the upstream processor's status feed *before* correlating with deploys". The rule came from a replayed incident in which a spike in card declines was misattributed to a deploy that was only coincidental. Looking at the payment processor's status first guards against blaming such a deploy.